OAuth 2.0 on the upstream service constrains the design of a Model Context Protocol (MCP) server: it has to be a remote server, and it needs support for the CIMD auth flow (the preferred one) or the DCR auth flow. By contrast, an API key or no auth at all is straightforward. This guidance, along with the pointer to `references/auth.md` for the OAuth case, belongs to the `build-mcp-server` skill in Anthropic's claude-plugins-official repository, within the mcp-server-dev plugin.